**One thinking setting for as many Claude models as possible: which comes closest?** *I'd like to hard-code a single value and special-case the exceptions.*

Use adaptive thinking, in which Claude determines whether to think and how much:

```json
{"thinking": {"type": "adaptive"}}
```

Two models need special handling: Claude Opus 4.5 and Claude Haiku 4.5 answer this value with a 400 error. It's accepted by Claude Fable 5.2, 5.1 and 5; Mythos 5.2, 5.1, 5 and Preview; Opus 5.6, 5.5, 5, 4.8, 4.7 and 4.6; Sonnet 5.6, 5.5, 5 and 4.6; and Haiku 5.5.

On a model that thinks by default, such as Claude Opus 5.5, sending it equals omitting the field, both for behavior and for caching. On Claude Opus 4.8, where the default is off, it turns thinking on.